Reviewing a pull request, Bilal notices that a colleague detaches a workspace from a rule by copying the line that attached it and passing the same ID variable. The Go code compiles, since both IDs are strings.

That ID is the wrong one. In the Anthropic Go SDK, the beta method `client.Beta.Organization.Federation.Rules.Workspaces.Remove` takes the workspace ID as its positional string argument, whereas `List` and `Add` on the same service take the federation rule ID. `Remove` also takes `anthropic.BetaOrganizationFederationRuleWorkspaceRemoveParams`, calls DELETE /v1/organizations/federation_rules/{federation_rule_id}/workspaces/{workspace_id}, and returns `*anthropic.BetaOrganizationFederationRuleWorkspaceRemoveResponse`. The corrected call, with `client` as the SDK client and `ctx` as a `context.Context`, passes `workspaceID`:

```go
var params anthropic.BetaOrganizationFederationRuleWorkspaceRemoveParams // fill in first
removed, err := client.Beta.Organization.Federation.Rules.Workspaces.Remove(ctx, workspaceID, params)
```